**Do I have to close and reopen Claude Code's diff panel to see new changes? And how do I close it anyway?**

Reopening isn't needed. The diff panel, which `/diff` opens beside the conversation in fullscreen rendering (Claude Code v2.1.287 or later, in a git repository, at 110 columns or wider), is refreshed every time Claude edits a file or runs a shell command. At the top it lists each changed file with counts of added and removed lines, and below the list it shows each file's diff. To dismiss it, either run `/diff` a second time or click the `✕` in the panel's header.